**How Code Review treats CLAUDE.md violations**

CLAUDE.md files in a repository are read by Code Review for Claude Code, the GitHub pull request reviewer on Team and Enterprise plans. When a pull request newly introduces a violation of a CLAUDE.md rule, the finding is reported at nit level (🟡), the severity for a minor issue that is worth fixing but not blocking. Claude also flags that the docs need updating if the code change makes a statement in CLAUDE.md outdated.